The Virtual Claude Workshop is aimed at business leaders whose working lives are spent in documents, spreadsheets, decks and workflows that cross several tools. Anthropic names six functions for this audience: Finance, Operations, Marketing, HR, Legal and Sales. It states the focus as three things, namely the product, the people who build it, and the work that attendees do every week.